A transcription bot built on the Zoom Meeting SDK for Linux can gain the right to record raw meeting data in three ways, according to the Zoom plugin's Linux transcription bot guide. One is holding the host or co-host role. Another is a recording token obtained through the Zoom REST API's `meetingLocalRecordingJoinToken` operation, and the last is a manual grant of recording permission by the host. Only one is needed, and the guide offers them as remedies for `CanStartRawRecording()` returning `SDKERR_NO_PERMISSION`.